The Anthropic webinar "Building Claude Commerce Agents" covered reference implementations of commerce agents in four industries. Those industries are retail, travel, telecom and entertainment. According to the webinar's description, Ali Shazal of Anthropic's Applied AI team would unpack these implementations and add advice drawn from his experience working with teams that build such experiences on frontier AI.